**With a `write:plugins` key, how much of a marketplace's lifecycle can Terraform-style automation own? Ideally all of it.**

Only a small part. A marketplace is the container that plugins live in, and the Plugins API for Claude Enterprise organizations offers no way to create one, link one to a repository, or delete one. Someone has to do those three things in claude.ai, whatever scope your key holds.

Your automation can read marketplaces, and it can set the default installation setting on a marketplace the organization owns. A workable split is to have an admin set up the marketplace in claude.ai, then let your code find its ID with `GET /v1/organizations/plugin_marketplaces` and manage the default through `POST /v1/organizations/plugin_marketplaces/{marketplace_id}`.